**Q: How does sec-default decide two names are "the same" when a plugin registers a tool?**

At `tool.register`, Claude Code's sec-default mod compares names folded, as a model reads them. Every character outside letters, digits, `-` and `_` becomes `_`; the name is then lower-cased; and each run of `-` and `_` collapses to one `_`. A plugin the organization seats counts under its name both composed and decomposed. On that comparison, the mod refuses a person's (`user`-tier) plugin named as an organization's server in any case or with other separators, one whose name and tool together spell the server, and one whose tool's own name folds to nothing.